**StockPilot workshop: core `uv` commands**

The StockPilot workshop (Code with Claude 2026, anthropics/cwc-workshops) is a `uv`-managed project whose commands go through `uv run`. Dependencies are installed with `uv sync`, which reads `pyproject.toml`; there is no requirements.txt. The `seed` command regenerates the data, `deploy starter` idempotently deploys the agent to Claude Managed Agents, and `stockpilot` sends an ad-hoc prompt to the chosen agent.

```bash
uv sync
uv run seed
uv run deploy starter
uv run stockpilot --agent starter "What's the stock for SKU-0042?"
```